**Closing the Claude Desktop gap in label blocking**

People can add their own local MCP servers and desktop extensions in Claude Desktop, and an organization's list of blocked Microsoft Purview labels doesn't apply to them. Sensitivity label blocking (beta, Enterprise plans) leaves them uncovered. An organization can stop them for anyone signed in to it, with the caveat that a policy on the computer can override its choice. The controls are in Organization settings > Plugins > Connectors (beta): turn off "Allow local MCP servers" and choose "Block all desktop extensions."